`updateBatchInternalAccounts` is the GraphQL mutation that the `tres-wallets-upload` skill of the TRES Finance plugin for Claude Code calls through the TRES MCP to upload on-chain wallets. It takes a list of `InternalAccountInput` and returns the accounts along with validation results:

```graphql
mutation UpdateBatchInternalAccounts($internalAccounts: [InternalAccountInput]) {
  updateBatchInternalAccounts(internalAccounts: $internalAccounts) {
    internalAccounts {
      id
      name
      identifier
      parentPlatform
      status
    }
    validationResults {
      iaIdentifier
      validationResult {
        issueType
        errorMessage
      }
    }
  }
}
```

This call is Step OC-7, the batch upload that follows the user's confirmation.